**`disable_parallel_tool_use` has no retroactive effect**

`disable_parallel_tool_use`, the Claude API setting that switches off parallel tool calls, has to be present on the request that returns `tool_use`. Adding it to a later request does nothing to tool calls that were already made. This is why the setting can look as if it were ignored: the likely cause is that it was set too late in the conversation.